**Design note: accounting for the organization-wide MCP connector switch**

Applications built on Claude Managed Agents (beta) may depend on Model Context Protocol (MCP) servers for external tools. An organization admin can disable the MCP connector from the Claude Console, so the design should cover that state. Amazon Bedrock does not offer this Console setting, so deployments there have no such switch to plan around.

**Operations that fail while the connector is off**

| Operation | Result |
| --- | --- |
| Creating a session for an agent that has MCP servers | Fails |
| Updating a session to add an MCP server | Fails |
| Validating an MCP OAuth credential stored in a vault (a registered credential collection) | Fails |

**Sessions already in progress.** These are not ended. They continue with their MCP tools unavailable, and each new turn begins with one `mcp_connection_failed_error` per MCP server. An agent with three servers therefore produces three such errors per turn.

**Ambiguity to handle.** The error type alone does not prove that an admin flipped the switch. `mcp_connection_failed_error` is also what a session reports for a network error, a timeout, or a non-authentication HTTP failure.

**A second creation-time failure.** Session creation can fail for an unrelated reason. An environment with `limited` networking produces a 400 error when a declared server's host is missing from `allowed_hosts`. Add the host there, or set `allow_mcp_servers` to `true` in the environment's networking to disable that check.